Cleared reminders belong in `messages` even though the model no longer receives their text. In the Claude Messages API, a reminder is cleared when a `role: "system"` message with `clear_at: "next_user_message"` has a later user message behind it (beta, header `mid-conversation-system-clear-at-2026-08-21`). Leaving it in place means the earlier messages do not change, which brings two benefits. First, the prompt cache keeps matching. Second, on models with preserved thinking, the thinking blocks that come later in the conversation stay valid.